**My agent loop rewrites old messages between calls to tidy up the history. We've always done that. Any problem on Claude Sonnet 5.6?**

Yes, if your loop returns thinking blocks to the model. Claude Sonnet 5.6 responses on the Messages API can include `thinking` blocks, the content blocks tied to the model's reasoning, and tool-use loops should pass each one back unchanged, empty ones included. Whenever a request includes those blocks, all of the content ahead of them has to stay exactly as it was. A request with an edited earlier turn can be rejected with a 400 error. Before migrating, look for any step in your code that alters history sitting in front of a thinking block you resend, and stop it from modifying that content.